A shipping company's prompt-screening service sits behind a gateway that rejects any caller lacking an API key header and a tenant header. The developer needs Anthropic's calls to carry both.

Inference hooks, which let a Claude Enterprise organization get allow or deny verdicts from its AI security server, provide **Custom request headers** in the endpoint dialog box. Up to 16 static headers can be defined there, and they accompany every verdict request so the server can authenticate the caller. Clicking **Save** stores them.

The values are encrypted in storage and write-only: after saving, the page shows just the header names. This matters when the gateway key changes. Saving any edit to the headers requires typing every value again, so the developer must have the tenant value at hand as well as the new key.